# Authoring skills for Claude Agent SDK sessions

A skill is a `SKILL.md` file that holds instructions, a description and optional supporting resources. The Claude Agent SDK has no programmatic API for registering skills, so you create them as files on disk, and you write them by the same rules as in Claude Code. The Claude Code skills guide covers authoring in depth, and its guidance applies to SDK sessions in both TypeScript and Python. Four topics make good starting points.

**Frontmatter.** The frontmatter reference lists every supported field. The `description` field deserves attention, because Claude invokes a skill when a request matches it. If a skill goes unused in a session, review whether its description is specific and carries the relevant keywords.

**Arguments.** A skill receives arguments through substitutions, which are placeholders in the skill's text. The basic ones are `$ARGUMENTS`, `$0` and `$1`. The full substitution table adds named arguments and the `${CLAUDE_*}` variables.

**Dynamic context.** A line of the form `` !`command` `` runs before Claude sees the skill content, which lets the skill inject dynamic context.

**Locations.** The guidance on where skills load describes every skill location, plugin namespacing, and which skill runs when two have the same name.

This file, saved as `.claude/skills/security-check/SKILL.md`, combines a description, an argument placeholder and a dynamic context line:

```markdown
---
name: security-check
description: Run a security vulnerability scan
---

!`ls`

Analyze $ARGUMENTS for SQL injection risks, XSS vulnerabilities,
exposed credentials and insecure configurations.
```